**Month-end spend check without opening an editor**

*Our finance lead pings me every few weeks asking what we've spent on Claude. I live in a terminal and already have Anthropic's `ant` CLI installed. Is there a one-liner for it?*

There are two commands, both from the beta Usage and Cost Analytics API, one for consumption and one for cost:

```bash
ant beta:organization:analytics:usage list   # /v1/organizations/analytics/usage
ant beta:organization:analytics:cost list    # /v1/organizations/analytics/cost
```

The second answers your finance lead's question. Both commands sit under `ant beta:organization`, the CLI namespace for the Admin API, which manages the organization itself. The Usage and Cost Analytics API serves Console and Claude Enterprise organizations alike. It is in beta, so keep that in mind before you build a recurring process on it.